**When `otlpEndpoint` and `otlpHeaders` take effect**

`otlpEndpoint` (the collector's address) and `otlpHeaders` (the routing headers) are read by Claude Desktop on third-party (3P) at launch. After either key changes, users must restart the app. To confirm that the telemetry export works, send a message in the app and then look at the collector's own request logs for arriving data.